Ask first, send later: a platform serving Claude to customers who don't have Enterprise Frontier Safeguards (EFS) should consult its Anthropic account team before sending their traffic under one condition. Their unmarked user profiles have no approval, which can lead Anthropic to refuse the requests. The condition that triggers this risk is having Access Transparency on, either for the non-EFS workspace that carries the traffic or across the platform's entire organization.